**Q: I assumed that if I want just one local session from the Claude Compliance API, I can request it directly by ID instead of going through the whole list. Is that right?**

Yes. The Claude Compliance API has an endpoint that retrieves one local session, with the session identified by `local_session_id` in the path:

```
GET /v1/compliance/apps/sessions/local/{local_session_id}
```

Two neighbouring endpoints do different jobs. Without the ID, `GET /v1/compliance/apps/sessions/local` lists local sessions across the organizations your key may read. With `/messages` appended after the ID, the request reads that session's transcript.